The Claude organization data export for Team and Enterprise Primary Owners records several details about shared artifacts. For each one it includes the Explore status and labels. It also includes what the organization features and the hearts that users gave, with no names attached to those hearts. Claude profiles are not part of the organization export; each person's profile is found in that person's own export.